**`ANTHROPIC_PROFILE` (Anthropic Rust SDK)**

`ANTHROPIC_PROFILE` is an environment variable that names a credential profile. In the Anthropic Rust SDK it is step one of the credential search that the builder's `build` method runs when neither `ANTHROPIC_API_KEY` nor `ANTHROPIC_AUTH_TOKEN` is set. The named profile comes ahead of a workload identity and ahead of the active profile. If the profile cannot be used, `build` returns `ConfigError::Credentials`. This example selects a profile called `work`:

```sh
export ANTHROPIC_PROFILE=work
```